A security analyst at a logistics company comes back from a long leave and tries to open the tool she used to check her team's code for problems. It won't open, and she can't start a new scan there either.

The cause is a retirement. According to the Claude changelog entry dated November 23, 2026, Anthropic retired the earlier version of Claude Security, so users can no longer open that version or start scans in it. The entry is marked "Deprecated" and applies to Enterprise accounts. Trying again won't help, because the earlier version itself is closed. She should look for her work in the latest version of Claude Security, where most projects in Claude Enterprise organizations have moved automatically.